**Q: Does hooking up our ITSM tool change anything for the Operations plugin's runbook command?**

It adds two things. In Anthropic's anthropics/knowledge-work-plugins repository, the `/runbook` skill uses the placeholder `~~ITSM` for an IT service management connector. When one is connected, the skill tells Claude to link the runbook to related incident types and change requests. It also tells Claude to auto-populate escalation contacts from on-call schedules. Those contacts are the people listed in the runbook's Escalation table, whose columns are Situation, Contact and Method. Both instructions apply only if the ITSM connector is connected; the command itself also works standalone with the details you supply.